Slack's mrkdwn is the formatting syntax that the Slack plugin's `draft-announcement` command tells Claude to use when composing an announcement. The command names three forms: single asterisks for emphasis, underscores for secondary emphasis, and a greater-than sign for callouts. It warns specifically against the double-asterisk form `**bold**`.

```
*bold*
_italic_
>
```